**Q: Our users are seeing warnings in Claude Desktop about older servers and SSH methods, and the help desk is getting tickets. Can I silence them completely?**

You can hide most of them, but not the last one. Claude Desktop v19.39161.1 (2026-12-17) extended the managed setting `disableConfigDeprecationWarnings` so that it also hides the new warnings about older servers and SSH methods. One message stays visible despite the setting: a final reminder still shows in the 24 hours before Claude may stop supporting them. Tell the help desk to expect that reminder, and keep in mind that hiding the warnings only affects what users see.